A reviewer looking for the role that can put retained data into a customer-held Enterprise Frontier Safeguards (EFS) bucket on Amazon S3, yet holds no grant to get or delete an object, will find it in the Terraform setup file. Its S3 permissions stop at `s3:PutObject`, `s3:AbortMultipartUpload` and `s3:ListMultipartUploadParts`, scoped to `slab/` and `media/` plus their counterparts below `safeguards-data/`. It may call `kms:GenerateDataKey` and `kms:Decrypt` on the bucket's key solely via S3 (`kms:ViaService`). This is the `ingest` role, and its policy is `anthropic-ingest`.